Viktor automates Windows servers and guards Claude Code's tool calls with a PowerShell script. When the script crashed, calls were blocked, which he relied on. Then he installed Git for Windows, and crashes stopped blocking anything.

His guard is a shell-form `PreToolUse` command hook with `onFailure` unset. It blocked on failure only while Git Bash was absent, and that ends once Claude Code finds Git Bash. Two fields fix it:

```json
{
  "type": "command",
  "command": "& \"$env:CLAUDE_PROJECT_DIR\\.claude\\hooks\\guard.ps1\"",
  "shell": "powershell",
  "onFailure": "block"
}
```

With `"onFailure": "block"` (Claude Code v2.1.295 or later), a failure or a timeout blocks the call with or without Git Bash. Setting `"shell": "powershell"` keeps the hook running in PowerShell from then on, instead of moving to Git Bash.